**Larger Claude models in Claude Code**

A larger Claude model is the recommended choice in Claude Code when a problem is genuinely hard, according to Lydia Hallie's July 7, 2026 article. Her examples are subtle bugs, unfamiliar domains and architecture decisions. A larger model also helps when the smaller one is confidently wrong however much context it receives, or when Claude had all the pertinent context, clearly tried and still failed. Hallie notes that larger models cope better with ambiguity, while smaller models do best when given specific instructions that direct execution.